No session exists for last Wednesday, so a surf school's developer cannot tell whether the agent that writes its morning conditions summary was never triggered or was triggered and rejected. His home-made check of counting sessions reveals only the gap.

Scheduled deployments in Claude Managed Agents (beta) keep a better record. Each time a deployment attempts to start a session, it creates a deployment run, which logs success or failure independently of the session lifecycle. A trigger can fail because the environment was archived, for example, or because session creation was rate-limited, and both leave a run behind.

A successful run carries the `session_id` of the session it created. A failed one has a null `session_id` and an `error`:

```json
{
  "session_id": null,
  "error": {
    "type": "environment_archived_error",
    "message": "environment `env_01abc` is archived"
  }
}
```

One exception: archiving or deleting the deployment's agent archives the deployment without recording a run.